**I'm new to MCP and assumed a tool just returns a string. In Rust I'm getting some kind of list instead. What am I supposed to pass to Claude?**

A Model Context Protocol (MCP) tool result's `content` is a list of blocks, and the blocks can be of different types. The Rust client in the "Build an MCP client" tutorial (docs version 2026-07-28) keeps only the text blocks and joins them with newlines into one string for Claude:

```rust
let mut payload = tool_result
    .content
    .iter()
    .filter_map(|block| block.as_text().map(|text| text.text.as_str()))
    .collect::<Vec<_>>()
    .join("\n");
```

Blocks that aren't text are filtered out and not forwarded. Watch for one edge case: with no text blocks, `payload` is empty. The client then serializes the result's `structured_content`, if there is any, and sends that in its place.